The pairing rules for an advisor in Claude Managed Agents (beta), the model an agent's primary thread consults mid-turn, come down to two conditions checked at agent save. First, the advisor model has to meet a minimum capability bar. Second, the agent's own model may not be more capable than the advisor, though equals can pair. Breaking either condition produces a 400. The set of valid pairs mirrors the executor-advisor table that governs the Messages API advisor tool, `advisor_20260301`.